**Matching 400, 403 and 429 to organization errors**

A 429 from the Claude API's beta token counting endpoint, `POST /v1/messages/count_tokens`, may hold the code `enforced_spend_limit_reached` in `error.details.error_code`. A 403 may hold `organization_media_urls_disabled`. Note that the similar-looking `organization_url_fetch_disabled` comes with a 400 rather than a 403, and so do `claude_code_key_creator_not_member` and `organization_on_hold`. Together these are five of the endpoint's organization-related error codes.